**Q: Three clients, three Console organizations, each linked to its own Claude Max, Ultra, or Team plan. Will they all behave alike once the included monthly API credits hit zero?**

No. The outcome depends on how each organization is funded:

- **It holds purchased credits.** Claude API requests carry on and draw from the purchased balance.
- **It has no credits of any kind left.** API requests stop, and they stay stopped until the plan's next monthly API credits arrive, unless someone purchases credits or turns on auto-reload.
- **It is invoiced through Anthropic sales.** Usage past the included API credits is billed as usual.

Work out which case applies to each client before launch. An organization running on plan credits alone is the one whose application goes offline when the balance is spent.